Yuki, an engineering lead, relies on one line that her team adds to every Slack request for Claude: "never push to the release branch." She treats the sentence as a lock and has configured nothing else.

The sentence isn't a lock. In Claude Tag, the product for tagging Claude in from Slack, constraints written in a task steer Claude but don't restrict it from performing a specific action. Anything typed to Claude goes into its working context, where it can be forgotten or overridden. Actions that Claude must not take have to be enforced outside the conversation, with controls like repository permissions, branch protection rules and required checks. Yuki can keep the line as guidance, and she should also set a branch protection rule on the release branch so that the repository itself enforces the limit.